Nine specialist agents need changing, and a platform engineer at a telecom provider must decide which to tackle first. For one of his two products he has usage traces; for the other he has none.

Anthropic's single-agent-loop-kit fixes the order in the Worklist section of `single-loop/PLAN.md`, a set of checkboxes written during the audit step. Merges come first (two subagents combined), then folds (a subagent becomes a skill, tools, or both, in the main agent), then as-tool changes (the subagent keeps its context and is called like a tool). The kit calls a merge cheap and fairly safe because the main agent changes least.

Inside each group, the highest-traffic items go first. With no traffic data, each group runs lowest risk first: fewest tools that change something, best eval coverage. His first product would be sorted by traffic and his second by risk.